**How do risk alerts reach my team?**

*Brand new to running a self-hosted Claude Managed Agents server. Is there per-agent notification setup for risk detection, or something simpler?*

Alerts arrive by email, and the setup is a single job at the server level: connect a mail server once so that risk detection can send alerts. Risk detection is the feature that has Claude review your agents' sessions each day for risky behavior.

With email set up, you are notified when a daily check finds high-risk sessions and when it pauses an agent. An example alert reports that an agent named Marketing Bot has a new high-risk session, flagged for using a credential it wasn't given. Setting up email is one of the recommended best practices.